# Worked example: one feature across four codebases

A team is building a checkout feature that touches four repositories: `shop-server`, `shop-web`, `shop-mobile`, and `shop-desktop`. They use Projects in Claude Code, which is in public beta on Pro, Max, Ultra, Team, and Enterprise plans. Claude starts a thread per task, and the cloud threads run as cloud sessions.

Adding all four repositories would make every cloud thread clone all four, relevant or not. Nearly every task touches the server and the web client, so the team adds those two in the **New project** dialog. They could also have used **Project settings > Environment** or asked Claude in the project conversation.

The other two go into the project instructions, the brief that each new thread starts from:

```text
This project builds the new checkout flow.
Mobile code is in shop-mobile and desktop code is in shop-desktop.
Add either repository only when your task needs it.
```

Threads now start small. At startup each one loads `CLAUDE.md`, `.claude/CLAUDE.md`, and `.claude/rules/` from the root of `shop-server` and of `shop-web`. Path-specific rules in those repositories don't load at the start. A thread assigned a mobile bug pulls in `shop-mobile` for that task alone.

The designer then uploads a prototype folder in the **Context** tab. Its `node_modules` directory and hidden files aren't added. The folder takes one of the 10 slots that uploaded folders and Google Drive folders share, whereas the single spec document she uploads next takes none.